**`BrowserFileUploadToolUseBlock` in the Claude Messages API**

`BrowserFileUploadToolUseBlock` is the Claude Messages API object for a call to the browser toolset's file upload action. It has `name: "file_upload"`, and its `input` is a `BrowserFileUploadInput`. That input sets the value of a file-input element on a page to one or more files. Two conditions apply to it: the `target` must be an element reference, and at least one of `paths` or `document_ids` is required. This input uses `paths`:

```json
{
  "target": { "type": "ref", "ref": "ref_7" },
  "paths": ["/tmp/photo.png"]
}
```